**Worked example: a calendar event schema for Claude structured outputs**

A developer wants Claude to turn meeting notes into an event record, using structured outputs, the Claude API feature that holds responses to a JSON schema. The schema has to stay within the supported part of JSON Schema.

Available types are object, array, string, integer, number, boolean and null. The keywords `enum`, `const`, `anyOf`, `allOf` and `$ref`/`$defs` work as well. Ten string formats are accepted: `date-time`, `time`, `date`, `duration`, `email`, `hostname`, `uri`, `ipv4`, `ipv6` and `uuid`.

```json
{
  "type": "object",
  "properties": {
    "starts_at": {"type": "string", "format": "date-time"},
    "length": {"type": "string", "format": "duration"},
    "kind": {"type": "string", "enum": ["call", "workshop"]},
    "seats": {"type": "integer"},
    "guests": {"type": "array", "items": {"$ref": "#/$defs/guest"}}
  },
  "required": ["starts_at", "length", "kind", "seats", "guests"],
  "additionalProperties": false,
  "$defs": {
    "guest": {
      "type": "object",
      "properties": {"email": {"type": "string", "format": "email"}},
      "required": ["email"],
      "additionalProperties": false
    }
  }
}
```

Both objects, the event and the guest, declare `additionalProperties: false`, which is required for all objects and is the only supported value.

Some tempting additions stay out. `seats` carries no `minimum`, because the numerical constraints `minimum`, `maximum` and `multipleOf` are unsupported. The string constraints `minLength` and `maxLength` and complex array constraints are unsupported too. Although `$ref` works, an event could not contain sub-events that point back to the event definition, since recursive schemas are not supported.